Gabriel looks after five firmware repositories and keeps one set of coding conventions in a separate folder, with a link to it from each repository. In one project, Claude Code reported `Instruction file not loaded`, giving this reason: `it's read from outside your working directories, where reads are blocked`.

That reason appears when two conditions hold together. The memory file, which carries instructions for Claude, resolves to a location outside the session's working directories, and the setting `permissions.blockReadsOutsideWorkingDirectories` is on. Gabriel's link sat inside the repository, but its target did not, so the file resolved outside.

To get the conventions loaded, he moves the file, or the target that the link points at, inside the working directories. After that he starts a new session. If the block is intended for this file, he can leave things alone, and the session runs without its instructions.